**Briefing: Anatole Rozan on Reversia's Problem, Model Choice and Goal**

Anatole Rozan is a co-founder of Reversia, a Paris-based company that uses Claude to translate Shopify stores. His statements in Anthropic's case study on Reversia cover three topics.

**The market.** "The existing translation apps on Shopify had massive gaps," Rozan said. "The translations themselves were literal and low quality, and most apps capped the number of languages you could add." The case study adds that key content types such as metafields and metaobjects were often not translated at all, and that internal linking for SEO was broken or ignored.

**The model.** Rozan described Claude as "overall more expensive than some alternatives, but we haven't found anything better to this day." In his view, that is what matters for a product whose entire value proposition is translation quality. Reversia's primary translation model at the time was Claude Sonnet 4.6.

**The goal.** After six months on Reversia, Rozan said, the AI should translate "as if it were an internal team member who knows your brand inside out." He named Claude's ability to reason about context, not just words, as what makes this possible.

Reversia's roadmap listed two planned features. Persistent brand memory would let the system learn each merchant's preferences over time, making translations progressively more on-brand with no additional glossary configuration. Automatic quality scoring would have Claude assess its own translations before publication and flag any segment under a confidence threshold, so that merchants review only what needs attention.